A champion switching teams is a trigger to ask who is responsible for each Claude plugin and each scheduled task, and the same question should come up once a quarter regardless. Ownership is then handed over deliberately. The review also adjusts how much Claude handles alone: more where its output has earned the extra scope, less where it has not, with a person taking the task back. Organizations carrying this practice beyond their Claude rollout are keeping the habit called reassignment.